**Q: Our Claude Code self-hosted runners are hardened so host credentials never enter a session. Does that cover the Bedrock credential too?**

It doesn't. Claude Code runs inside the session, so the credential it uses for Amazon Bedrock or Google Cloud's Agent Platform has to be readable there, and hardening can't keep it out. The shell commands Claude runs, your Claude Code hooks, and stdio MCP servers inherit the session's environment and run as the same user, so they can read credential variables and files.

Anyone who gets code to run in a session, including through prompt injection, can use that credential at your cost for as long as it is valid. Attach the narrowly scoped model policy or role to an identity that can do nothing else. Self-hosted environments are a Team and Enterprise public beta.